A product director at a software company is preparing next year's roadmap and needs a fresh area to organize it, after first seeing what her colleagues have already set up in Adobe Workfront. She asks which parts of the Adobe Workfront plugin in the Claude marketplace apply to planning. The plugin lists four tools with the `planning_` prefix, and every one has "workspace" in its name. Two are named for reading: `planning_get_workspace` gets a workspace, and `planning_get_workspace_list` gets a list of them. Two are named for creating: `planning_create_workspace` makes a workspace, and `planning_create_workspace_from_template` makes one from a template. The list tool matches her survey of existing work, and the two create tools match the new area she needs.